Removing the firewall rule for `api.anthropic.com` after the first install of a Claude Enterprise MCP tunnel blocks a later certificate authority (CA) replacement. That destination is needed on every run with a setup token, and the component making the call is `setup`. Runtime traffic comes from two other components. Long-lived connections to Anthropic belong to `tunnel-client`, and connections to your MCP servers, using whatever ports and protocols your routes define, belong to `mcp-proxy`.